**Q: How do I make something run on a schedule in Claude Cowork? And will it still work with my laptop shut?**

A scheduled task runs on its own at the time you set, and there are two ways to create one in Claude Cowork. You can ask Claude to set up a scheduled task, or you can open **Scheduled** in the sidebar and add a new one.

The laptop matters if the task uses a folder on your computer. In that case the computer has to stay on and awake, with the Claude desktop app open, so that Claude can access the folder. For example, a morning task that uses a local folder at 8am needs the machine awake at 8am.